**How long should a CLAUDE.md be? More context is better, surely, so I was going to paste in most of our wiki.**

Hold off on the wiki. The target for `CLAUDE.md`, the markdown instruction file that Claude Code reads at the start of every session, is short and signal-dense: under roughly 200 lines.

The reason is that every line is loaded into context on every request. Claude Code doesn't summarize or truncate the file, so whatever you paste in takes up context-window space in full. Check each line by asking whether it is worth that cost, and cut the ones that aren't.